While reviewing a chart, a claims examiner at an insurer sees that the clinician named a chronic condition without a subtype. An attached lab result hints at a complication that the clinician never wrote down. She wants to know whether an automated coder would choose a more detailed code on the strength of that lab.

The ICD-10-CM Coding Skill in the Claude for Healthcare plugin would not. Its rule of documented specificity is to code exactly what the clinician documented. When the note doesn't subtype a condition, the skill uses an unspecified code. When the note does subtype it, the skill uses the specific code. It never infers complications from labs or imaging alone.

For this chart, the skill gives the unspecified code and adds no complication. Had the clinician documented the subtype in the note, the specific code would have been the result.